**My grep for `httpx` returned forty hits across the repo. Does moving the `anthropic` Python SDK from 0.x to 1.x mean editing all of them, plus every place I set a timeout?**

Probably far fewer. SDK 1.x switched its HTTP layer from `httpx` to the compatible fork `httpx2`, and that switch only matters for `httpx` objects that cross the SDK boundary. For each hit, ask whether the object is passed to the SDK or received from it. If neither is true, such as a call to some unrelated service, leave it.

Plain values are not `httpx` objects, so they need no edit:

```python
from anthropic import Anthropic

client = Anthropic(timeout=30.0, max_retries=3)
```

That code is the same on 0.x and 1.x. By contrast, `timeout=httpx.Timeout(60.0, connect=5.0)` passes an object in, and that object must now come from `httpx2`.